**Per-message effort message: three edits to avoid**

The per-message effort message is the `system` entry that changes Claude's effort mid-conversation (Claude API beta, select models). It belongs after everything already sent and should stay at that spot in every later request. Three edits cause trouble on models with preserved thinking: inserting the message earlier, moving it, and removing it. Each invalidates the thinking blocks that come after the message, and `prefix_mismatch_behavior` determines how the API handles those blocks.